**When does an Owner actually use that "Tunnel OAuth configuration" option in the claude.ai connector dialog?**

In one of three cases. An OAuth authorization server that is inside your network, or whose source-IP allowlist blocks Anthropic, needs its own route on the Claude Enterprise MCP tunnel. Its state decides how the MCP server's connector is added:

- **No route yet:** Set up OAuth sign-in through the tunnel in place of the standard steps.
- **A route, no split metadata:** Set the **Tunnel OAuth configuration** in place of the standard steps.
- **A route and split metadata published:** Check that `authorization_servers` in the MCP server's `/.well-known/oauth-protected-resource` lists that route's hostname, and then follow the standard steps.

In the standard steps, the Owner leaves **Tunnel OAuth configuration** off.